An MES production export with ten times the volume of the ERP item master still does not set the format for part numbers. Row count is not what settles a disagreement over how a key is written; the system named as authoritative for that key does, and the other side is normalized toward it. The Claude for Manufacturing plugin gives Claude this instruction in the join-keys reference of its `data-consolidate` skill, under the rule "Source of truth decides direction."